**Q: I pressed Stop in my Claude Code on the web session, thinking it halts everything, but my background agents kept going. Why?**

Stop no longer covers them. In Claude Code 2.1.359 (January 5, 2027), Stop in your own cloud sessions on Claude Code on the web was changed to end only Claude's current reply. Background agents in that session keep running after you press it. They can still be halted, but as a separate step: stop the background agents on their own. If you want both the reply and the background work to end, press Stop for the reply and then stop the agents separately.